**Our internal MCP server isn't in any of the usual 10/172.16/192.168 ranges. How does self-hosted Claude Managed Agents reach it?**

Allow it by IP address. The private hostname option is meant for names that resolve into `10.0.0.0/8`, `172.16.0.0/12`, or `192.168.0.0/16`. An IP address is the choice when the Model Context Protocol (MCP) server is in another range, and also when you don't control its DNS records.

1. Add the address to `mcp.allowed_hostnames` in the settings file.
2. Apply the change.
3. Use the address in the agent's MCP server URL.

The MCP server's certificate must include that address. List it only if you trust your other allowed MCP servers, since they can redirect requests to it.